**A conversation about the first run of a Claude API latency search**

Two engineers are planning a measured search, in which many latency changes to their Claude API workload will be weighed on an eval.

**Ines:** I'd like to put the lower-effort candidate into the very first run and save some time.

**Tomas:** The first run has no candidates in it. It's our current setup, the baseline, run twice side by side over identical tasks.

**Ines:** Comparing something with itself seems wasteful.

**Tomas:** Whatever separates those two runs is noise, and we get it in both seconds and quality. With it we can write the decision rules with real numbers in them. The same run feeds the price estimates for the plan, and it feeds the eval check, which has to happen before every search.

**Ines:** Then we set the quality bar. I'd skip any configuration that I expect to miss it.

**Tomas:** The bar doesn't work that way. Whether it's the one the user picked or the default, it governs what we keep. It never governs what we test. We write it down with its number and a test, for instance that the lower end of the interval over tasks is at or above the bar.

**Ines:** And if today's setup can't pass that test itself?

**Tomas:** Then our first job changes. We look for a configuration, meaning a combination of model, effort and thinking, that does clear the bar. From that point on it serves as the baseline, and we decide this handling now, together with the rules.